**Why would faster coding force a company to rethink its org reviews and check-ins?**

Boris Cherny, the creator of Claude Code at Anthropic, made this argument in an Office Hours with Boris Cherny interview with DoorDash co-founder and CTO Andy Fang. He said the speed of coding used to be the limiting factor, and it capped the speed of delivery. That constraint, in his account, dictated how teams were set up, why process and org reviews were needed, and the cadence of check-ins. Cherny's conclusion was that because engineering is now so fast, companies are forced to rethink all of those things.